**One of my helper functions hands back a `bytes` ID, which I drop straight into `extra_headers`. Fine on 0.x of `anthropic`. Will it survive the upgrade?**

It won't. A `bytes` object as a header value raises in version 1.x of the `anthropic` Python SDK, which makes this one of the breaking changes of the upgrade. Convert the value to a string with `.decode()` before passing it:

```python
# Before
extra_headers={"X-Job-Id": job_id_bytes}

# After
extra_headers={"X-Job-Id": job_id_bytes.decode()}
```

While you're there, search the other places where your code sets headers, such as `default_headers` and `with_options(default_headers=...)`, for values that arrive as `bytes`, and decode those the same way.